**Catching a mistyped rate before it is saved**

A typo in a labor, burden, margin or downtime figure needs one chance to be spotted before setup of Claude for Manufacturing saves it. The plugin's `onboarding` skill allows exactly one echo of the values for this purpose and none elsewhere in the conversation. Saving waits for the user's yes, and later confirmation refers to each rate by its name without the number. The echo appears in the approval draft under the heading "Commercial rates — internal, check these before you say yes."